A website-hosting company has an agent, built on the Claude API, that repairs broken customer storefronts. It passes nearly every internal test, yet real complaints such as "my checkout button does nothing" leave it stuck. Each test prompt turns out to name the faulty file and quote the error from the log.

An eval (a scored set of test cases) written this way hands the investigation over in the prompt. When a diagnose-or-fix case already includes the log line, the failing test name or the file, it measures whether the model can read a hint, not whether it can find one.

The company should rewrite each case as a symptom, worded as a shop owner would plausibly report it: "Checkout stopped working this morning." The agent then has to fetch the logs and locate the file itself, which is the skill the eval was meant to score.